**Closing the Statistical Plan: Sub-Groups, Listings and Exploratory Work**

The clinical-trial-protocol skill in Anthropic's anthropics/healthcare GitHub repository ships an asset named FDA-Clinical-Protocol-Template.md. It is a suggested format for Phase 2 and 3 trials funded by the National Institutes of Health (NIH) and run under an FDA Investigational New Drug (IND) or Investigational Device Exemption (IDE) application. Its statistical chapter, Section 9, ends with three short subsections.

Section 9.4.7, Sub-Group Analyses, asks two parallel questions. The writer describes how the primary endpoint will be analyzed by age, sex, race/ethnicity or other demographic characteristics, and then does the same for the secondary endpoints. A protocol that plans no such analyses has to justify why they are not warranted. The template's example of a justification is a study intervention only for use in men or children.

Section 9.4.8, Tabulation of Individual Participant Data, calls for a single statement: whether individual participant data will be listed by measure and time point.

Section 9.4.9, Exploratory Analyses, sets a limit and a duty. In the template's words, "Exploratory analyses cannot be used as confirmatory proof for registration trials." Every planned exploratory analysis should nonetheless be specified in the protocol.

The template then leaves statistics and opens Section 10, Supporting Documentation and Operational Considerations. Its first part, 10.1, Regulatory, Ethical, and Study Oversight Considerations, uses its subsections to describe the regulatory and ethical considerations and the context for conducting the trial. The guiding ethical principles that the study follows appear elsewhere, in the Statement of Compliance at the beginning of the protocol.